**Briefing: the CREparser Lease Abstraction plugin**

CREparser Lease Abstraction is a plugin in the Claude marketplace, listed at https://claude.com/marketplace/plugins/creparser-lease-abstraction with an "Add to Claude" link. It works on commercial real estate leases. To abstract a lease, in the sense that the plugin's name uses, is to pull selected information out of the full document and sort it into categories.

*What the listing says it produces.* According to the listing, a lease is abstracted into four kinds of output:

1. key terms
2. rent schedules
3. critical dates
4. risk flags

The listing adds that every term is "linked to its highlighted clause in the PDF", which ties each extracted term to the lease wording that it came from.

*What it contains.* Two components are included. The first, Creparser Leases, connects to `mcp.creparser.com`. The second is named `lease-abstraction`.

*What the second component covers.* The description of `lease-abstraction` says that it uses CREparser both to abstract and to review commercial real estate lease PDFs, and that amendments are handled along with the leases themselves. Its outputs are the same four categories named above, and it is described as citing every term to its highlighted clause.

These capabilities are claims made in the plugin's marketplace listing.